**What does `slack_grid_channel` contain?**

*I'm new to the Anthropic Terraform provider. While reading Claude Tag workspace data I ran into something called `slack_grid_channel`. What would I find inside it?*

In the `anthropic_beta_claude_tag_slack_workspaces` data source, `slack_grid_channel` is one of the settings levels listed under `items.sources.model` and `items.sources.reply_mode`, the blocks that say where a workspace's model and reply mode values come from. It holds a nested `slack` object, described as "Slack's own identifiers for the channel under that other workspace." Two read-only strings sit inside that object:

- `channel_id` is Slack's identifier for the channel. It starts with `C` or `G`, such as `C0456EFGH`.
- `workspace_id` is Slack's identifier for the workspace the channel is in. It starts with `T`, such as `T0123ABCD`.

A full path looks like `items.sources.reply_mode.slack_grid_channel.slack.channel_id`.